An in-house lawyer at a shipping company spends his mornings skimming regulatory feeds from many countries, then loses most of a day every other week compiling a status report for executives. He wants those hours back for judgment calls.

Anthropic reported that Claude Cowork changed both jobs for its own legal team. Regulatory monitoring across dozens of jurisdictions went from reading everything and hoping to catch what matters to reading what Claude flagged and deciding. The team reads what is material instead of triaging the full feed.

Biweekly legal updates for the executive team used to take the better part of a day to compile. According to Anthropic's guide "How teams at Anthropic use Claude Cowork," they now take a fraction of that, because Claude does the synthesis across intake tickets, Slack threads and matter status before anyone opens a document.